`./memory_store_preferences.yaml` is the file for the preferences memory store in the daily-brief quickstart of anthropics/claude-quickstarts, which runs on Claude Managed Agents. The deployment attaches it under `resources` with `access: read_only`. Its instructions tell the agent three things: the store holds the reader's preferences, they are to be re-read every run, and the agent must never write there.

```yaml
  - path: ./memory_store_preferences.yaml
    access: read_only
    instructions: The reader's preferences. Re-read them every run. Never write here.
```